**There's a faint line under a tool call reading "Not run · auto mode's check had no usable answer". What is it and how do I see more?**

That dim row is how an interactive Claude Code session reports that auto mode's classifier, the model that checks actions, was unavailable. It appears under the tool call in place of the longer "temporarily unavailable" message. The same row can also stand in for a message saying the server gave no verdict, or, outside a remote session, for one that begins `Auto mode could not evaluate`. Press `Ctrl+O` to open the transcript viewer and read the underlying message. Before v2.1.296, the message was displayed as a red error instead.